Handing over a property-maintenance ticket sorter, an engineer wants to leave a runbook so that the next person can rebuild its Claude login on a fresh Azure Kubernetes Service (AKS) cluster. The Azure side is Entra Workload Identity, which federates a Kubernetes service account with a user-assigned managed identity for Workload Identity Federation (WIF) to the Claude API. The steps run in this sequence:

1. Enable the OIDC issuer and workload identity on the cluster, and save the issuer URL.
2. Create a user-assigned managed identity, noting its Client ID and Object (principal) ID.
3. Create the Kubernetes service account, annotated with that Client ID.
4. Create a federated credential on the identity, using the saved issuer URL.
5. Label the pod and set its service account.
6. Decode a sample Entra token fetched from inside a labeled pod.

Later steps consume values from earlier ones. The Claude API audience app registration must also exist in the Entra tenant.